**Q: I'm new to OAuth and adding Zoom sign-in with PKCE. Where am I supposed to keep the random secret my app generates while the user is away at Zoom's approval screen?**

That secret is the `code_verifier`, and it has to be stored securely until your app trades the authorization code for tokens. The PKCE (Proof Key for Code Exchange) guide in the Zoom plugin's OAuth skill, under `partner-built/zoom-plugin` in Anthropic's knowledge-work-plugins GitHub repository, gives a location for each kind of app. A server-side app puts it in the session:

```javascript
req.session.pkce_verifier = code_verifier;
```

Mobile apps use the platform's secure storage instead, which means Keychain on iOS and EncryptedSharedPreferences on Android. Your callback later reads the verifier back from that spot and sends it with the token request.